The Compliance API gained coverage of Claude in Chrome sessions in a change that Anthropic's changelog announced on September 18, 2026. Its local session endpoints now also return transcripts of those browser sessions. The feature is in beta and applies to Claude Enterprise organizations. Anthropic filed the entry under the Claude product and tagged it for Security and Legal departments.